**Q: If our Claude workspace default is set to US inference, are developers locked into it, or can a single call still go global?**

A default doesn't lock anything. The workspace setting `default_inference_geo` is only the fallback used when a Messages API request omits `inference_geo`, the parameter that picks where model inference runs. A request can override the default with any other geo that the workspace allows.

What's allowed is set by a second setting, `allowed_inference_geos`. With both `"us"` and `"global"` allowed and a default of `"us"`, a call without the parameter runs in the US, and a call with `inference_geo="global"` is accepted on Claude 4.6 and later models. With only `"us"` allowed, that second call gets a 400 error. The default must itself be one of the allowed geos.